**Three reactions to a refusal, compared**

After an authorization server turns down an agent's grant, a developer has three obvious moves. Opening a new Claude Managed Agents session doesn't escape the wait, since Anthropic backs off for new sessions too. Messaging the existing session again is the normal way to retry. Recording the credential's values, archiving or deleting it and creating a new one requests a token at once. These options apply to `wag` credentials, used for workload authorization grants in beta.